Hobbyists using a family-tree research app would like to read the search strategy behind each report. The app's fast model gets that strategy from a stronger model, but the developer receives only encrypted text.

The app relies on the advisor tool, in beta on the Messages API with the header `advisor-tool-2026-03-01`. The executor is the model doing the task, and the advisor is the model it consults. Readable advice requires an advisor that meets two conditions. It must return plaintext, which only Claude Opus 4.8, Claude Opus 4.7, Claude Opus 4.6, Claude Sonnet 5 and Claude Sonnet 4.6 do. It must also be accepted by the chosen executor. A `claude-sonnet-5` executor with a `claude-opus-4-8` advisor satisfies both.

Not every executor allows this. Some accept only advisors whose advice is encrypted, so the developer should check the valid model pairs before promising the feature to users.